Customer care, purchase research, memory and personalization, planning toward a goal, and search and discovery are each packaged as a skill that loads on demand. Instructions that apply to most turns are treated differently: presentation rules, cart and checkout semantics, and grounding stay in the system prompt. This split by frequency of use organizes the instructions of the shopping agent in the open-source Claude for commerce blueprint.